The second request with a given JSON schema usually avoids a delay that the first one incurred on the Claude API, thanks to a cache that lasts 24 hours. On Claude Opus 5.6 and Claude Sonnet 5.6 that saving is not assured, since an identical JSON output schema can be processed again later, and doing so often can bring a 429 or 529. The step behind the initial delay and these errors in structured outputs is schema compilation.